An engineering manager at a university IT department wants to label each container of agent memories on Amazon Bedrock with the owning team and the project, so that her staff can tell them apart. She asks where such labels belong and how many will fit.

The Anthropic Terraform provider's `anthropic_beta_bedrock_memory_store` resource has an optional `metadata` argument for this. It is a map of strings holding key-value pairs for the user's own use. Three limits apply: at most 16 pairs, keys of up to 64 characters, and values of up to 512 characters.

```terraform
resource "anthropic_beta_bedrock_memory_store" "advising" {
  name = "User Preferences"
  metadata = {
    team    = "student-services"
    project = "advising"
  }
}
```

The keys `team` and `project` are her own choice. These two pairs leave her room for 14 more on the same memory store.